**Q: I'm tired of writing JSON schemas by hand for my tool definitions. Can the Claude Rust SDK generate them from my structs?**

It can, once you enable the `schemars` Cargo feature of the `anthropic` crate (public beta), which is not a default:

```sh
cargo add anthropic --features schemars
```

The feature derives JSON schemas from Rust types. For tools, it gives you `Tool::for_type` and `Tool::strict_for_type`. It covers structured outputs as well, through `Messages::parse` (in `resources::messages`) and `JsonOutputFormat::for_type`. Both `Tool` and `JsonOutputFormat` live in `types::messages`. If you work with the beta types, `BetaTool` and the others have the same methods.